**Q: I'm new to privacy work. How much detail does the claude-for-legal default PIA want about the data itself and where it goes?**

Quite a lot, spread over the first three numbered sections of the default Privacy Impact Assessment template in the privacy-legal plugin's pia-generation skill.

The description of processing names specific data fields (writing "user data" doesn't count), the data subjects, the purpose, and whether any collection is new or existing data is being reused.

Next, the lawful-basis table assigns a basis to each purpose. For legitimate interest, the notes summarize the balancing test; for consent, they say how consent is obtained.

Finally, the data flow section covers collection, storage (system, region, encryption), access, sharing with third parties including which data processing agreement (DPA) governs it, and retention with its deletion mechanism.